**Handing a misbehaving Claude Managed Agents run to a teammate. All I have is the session object in Ruby. Can that become a trace URL?**

Yes, `session.id` is the piece you need. Once `client.beta.sessions.create` has returned the session, interpolate its ID into the trace link:

```ruby
trace_url = "https://platform.claude.com/workspaces/default/agents/sessions/#{session.id}"
puts "Trace: #{trace_url}"
```

Check the `default` segment before sharing the link. It is correct only when the API key that you used is in the Default workspace. If the key belongs to any other workspace, replace `default` with that workspace's ID and leave the rest of the path, `/agents/sessions/` followed by the session ID, unchanged.